`clinical-trial-forecast/prompts/copyedit_section.md` is a prompt file of the Clinical Trial Forecast skill in Anthropic's anthropics/life-sciences GitHub repository. It casts Claude as copy editor for one part of a report and asks for a rewrite that a specialist can read in ten minutes while trusting every number. The file is a template, with placeholders such as `{{style_guide}}`, `{{report_kind}}`, `{{indication}}`, `{{asset}}`, `{{audience}}`, `{{title}}` and `{{section}}`. Its opening lines give the inserted style guide priority over any conflicting instruction:

```
READ FIRST — the style guide below overrides any conflicting instruction in this prompt.
{{style_guide}}
```